**Q: How does inventory-planner handle stuff that just sits there?**

A: Zero-velocity and very slow items go on a separate list and are never reorder candidates. The inventory-planner skill in Anthropic's Small Business plugin defines three categories:

- Zero velocity means no units sold in 28 days, and the item is reported as a slow mover with the cash tied up in it.
- Overstock means more than 120 days of cover, reported as the excess units and the dollars.
- Dead stock means no movement in 90 days, and Claude suggests clearing, bundling or discounting it.

The skill then totals the cash sitting in these items. It describes that total as usually the most surprising number in the whole report and often the most useful one.